A retired teacher took part in two research interviews with Claude, one finished in the middle of September 2026 and another in October 2026. He assumed that one description of data handling covered both.

Both sessions ran on Anthropic Interviewer, the research survey tool on consumer products such as Claude Free, Pro and Max, and the applicable description depends on the completion date. The Anthropic Privacy Center has one article for sessions completed on or after September 29, 2026, explaining how responses from those sessions are collected and used. A separate article covers sessions completed at other times. His October interview falls under the first article, and his mid-September interview falls under the second. A session completed on September 29, 2026 itself belongs with the first.